An automated tester for a mobile puzzle game takes a screenshot after every move and attaches it to the next user message. After a hundred moves the conversation is bloated, and deleting old screenshots in code costs Claude Fable 5.1 its earlier reasoning.

Preserved thinking on the Claude API requires the history before each replayed `thinking` block to stay as it was sent, so client-side deletion is an edit. The way to clear old tool results later is server-side context editing: `clear_tool_uses_20250919`, available under the beta `context-management-2025-06-27`.

Placement of the images matters. When the screenshot tool returns each image inside its own `tool_result`, server-side context editing can clear those images along with the other tool output. The tester then keeps sending its history unmodified, with no stripping code, and the API does the clearing.